A university IT technician is writing the configuration file for Claude Desktop on lab computers. His manager has decided that the app's home should be switched off on those machines, and he needs the exact key and value, since the lab has no device-management system and uses a local JSON file.

Claude Desktop v2.31226.0 (2026-10-08) added a managed configuration key for this, labelled Desktop home. It is an enum with two values, `standard` and `off`. Organizations that deploy through MDM, using a plist or the registry, set it as `desktopHome`. In JSON, which serves both local-file and bootstrap remote configuration, it sits inside the `chatSurface` object:

```json
{
  "chatSurface": {
    "desktopHome": "off"
  }
}
```

To choose the other value, he would write `"standard"` in the same place. The key first shipped in v2.31226.0.